Pinned digests on forward proxy images stay in place through an upgrade of the Claude Enterprise MCP tunnel stack. These are the images that you built with your forward proxy's certificate authority (CA) added. Because the upgrade keeps those digests, you have to build again on the new release and pin the resulting digests before every upgrade. Repeat only the five steps in "Add the forward proxy's CA to the images," which include the pinning.